A C++ developer adding video calls to a warehouse dispatch console does not want SDK pointers scattered across her dialog code. She is looking for one place to keep them and a short list of methods for the interface to call.

The Win32 pattern in the Zoom plugin's UI Integration Guide for Zoom Video SDK Windows uses a native C++ class, `ZoomSDKManager`. It privately holds pointers to the SDK object, the session and the delegate that receives callbacks:

```cpp
class ZoomSDKManager {
private:
    IZoomVideoSDK* m_pZoomSDK;
    IZoomVideoSDKSession* m_pSession;
    CustomZoomDelegate* m_pDelegate;
    
public:
    bool Initialize();
    bool JoinSession(const std::string& name, const std::string& token, ...);
    bool StartVideo();
    bool StartVideoPreview(HWND hwnd);  // Canvas API!
    bool SubscribeRemoteVideo(HWND hwnd, const std::string& userId);
};
```

All five methods return `bool`. The last two take a window handle (HWND), because the Canvas API lets the SDK render video directly into a window. No C++/CLI wrapper is involved, since the SDK is native C++.